**First time building with Claude's computer use toolset. Can I hand back the raw screenshot from a big monitor and let the API scale it?**

Resize it in your own application first. Screenshots and zoom images that you return to the computer use or browser use toolsets travel in a `tool_result`, and the Claude API responds with a validation error when such an image exceeds the model's limits; it does not downscale. Those limits are 2,576 px on the long edge and 4,784 visual tokens (28×28-pixel patches) for Claude 4.7 and later models, and 1,568 px and 1,568 tokens for all others.

Other oversized images are downscaled by default. To have one of those rejected with an error too, set the `transformations` field on its image block.